**`manual` marketplaces and release pipelines**

A `manual` marketplace is the kind that a CI release pipeline needs for publishing plugin builds through the Claude Enterprise Plugins API. The plugin has to sit in one, since a marketplace synchronized from Git takes no uploads. It also has to be organization-owned. The pipeline authenticates with an Enterprise Admin API key carrying two scopes, `read:plugins` and `write:plugins`.